Even artifacts with a short shelf life left the Claude Code team with pieces worth reusing; one engineer, for instance, kept a design-decisions format as a skill to run again. From that experience comes the recommendation in "How the Claude Code team uses Artifacts" by Kevin Martin: check the prompt and the layout of an ephemeral artifact, and save them before throwing the artifact away.